**My monitoring code reads `requests_per_minute` from every entry of the Claude organization rate limits response. Will that field always be there?**

Don't count on it, because limiter types vary by group. In Anthropic's example response from the Rate Limits API endpoint `/v1/organizations/rate_limits`, the `model_group` entries each list `requests_per_minute`, `input_tokens_per_minute` and `output_tokens_per_minute`. The `batch` entry, for the Message Batches API, has `"models": null` and a single, different limiter. These are its relevant fields:

```json
{
  "group": { "type": "batch", "id": "rlg_01Wn3pBz6kCg9vHtQ7mLxD5a" },
  "models": null,
  "limits": [{ "type": "enqueued_batch_requests", "value": 500000 }]
}
```

Check `group.type` first, or loop over `limits` and act on each item's `type` rather than expecting a fixed set. The 500000 is an example value.